A per-model breakdown from the beta Usage and Cost Analytics API on Claude Platform can include a row with no model name, because code execution usage has no `model` value and reports `null` in `group`. Lacking a value on one row is only one explanation for a blank dimension. Check also whether the request listed that dimension in `group_by[]`, since ungrouped dimensions stay `null`, and whether the dimension applies to this organization's type at all.